An agent backend that starts two builds for Claude needs its own way of remembering which of them still owe a result. The Claude Messages API won't supply that information: it doesn't say which calls are running, and it works out a call's state purely from what the conversation contains. Executing each job, tracking it and delivering its outcome are the application's tasks under async tools, the feature for answering slow calls with `status: "running"` first.